Collecting a Client ID, a URL or a secret from an admin is handled through ordinary conversation in the `/claude-for-msft-365-install:setup` wizard, which configures the Claude Office add-in. Claude is instructed to ask the admin to paste the value and then take it from the admin's next message. A value copied out of a console is a free-form string, so a choice picker does not fit. Real decisions are different: for questions like gateway vs Vertex, or per-user vs org-wide configuration, the wizard reserves the picker tool named AskUserQuestion.